**Q: I'm pulling usage and spend numbers from Claude Platform on AWS into an internal report. What permissions does the reporting role need?**

The two Usage and Cost Analytics API routes each have a dedicated IAM action. Usage figures come from `GET /v1/organizations/analytics/usage`, which requires `aws-external-anthropic:ListAccountUsage`. Cost figures come from `GET /v1/organizations/analytics/cost`, which requires `aws-external-anthropic:ListAccountCost`. A report that shows both needs both actions, and one that shows only usage can skip `ListAccountCost`.

In CloudTrail, these two calls appear as Data events. That differs from other `/v1/organizations/` routes such as the workspace routes, which are logged as Management events.